**Anthropic's knowledge-work-plugins repo has a Zoom plugin with something called `rivet-sdk` in it. What is that for?**

It is one of the skills in the Zoom plugin, a partner-built Claude plugin that lives at `partner-built/zoom-plugin` in the GitHub repository anthropics/knowledge-work-plugins. The `rivet-sdk` skill is a reference skill for the Zoom Rivet SDK, Zoom's JavaScript and TypeScript server framework. It is meant for use after a conversation has already been routed to a Rivet-based server workflow. From that point it supports implementation work in five areas: auth handling, webhook consumers, API wrappers, multi-module composition, and Lambda receiver patterns.